A log line that should read "Archived at:" followed by a time needs an unwrapping step in Java. When a Claude Managed Agents agent (a persistent definition of model, system prompt and tools) is archived, the Java SDK hands back the moment of archiving inside an optional. Applying `orElseThrow()` takes the value out. The archiving itself is one beta call that needs just the agent's ID, `client.beta().agents().archive(...)`, and the accessor to unwrap is `archivedAt()`.

```java
var archived = client.beta().agents().archive(agent.id());
var archivedAt = archived.archivedAt().orElseThrow();
System.out.println("Archived at: " + archivedAt);
```